During a review meeting, a client learns that her advisor uses AI and asks whether the company behind it now watches her accounts or places trades. The advisor can answer from the Claude for Financial Advisors disclosure. It says Anthropic does not make investment decisions, act on behalf of clients or users, or monitor accounts, portfolios, holdings, customers or market activity. It says Anthropic does not exercise discretion or authority over any account or transaction, does not facilitate or execute transactions, and does not provide ongoing portfolio management or advisory services. The disclosure adds that Anthropic does not consider any person's financial circumstances, investment objectives, risk tolerance, tax status or other personal characteristics when generating outputs.